A finance lead, Noor, sees "2500 USD" on an internal dashboard next to a small Claude agent that was just switched back on. She asks the developer why a daily order report has a limit in the thousands of dollars.

The dashboard is misreading the unit. The agent is a Managed Agents deployment (a configured instance of an agent), and the figure comes from the deployment object returned by the beta Claude API endpoint `POST /v1/deployments/{deployment_id}/unpause`. Anthropic's example response shows the `budget` field like this:

```json
"budget": {
  "max_list_cost": {
    "amount": "2500",
    "currency": "USD"
  },
  "type": "limit"
}
```

The budget's `type` is `limit`, and `max_list_cost` holds an `amount` and a `currency`. The amount is a string in cents, so `"2500"` means $25, just as `"500"` means $5. The developer converts the string to a number and divides by 100 before displaying dollars.